The first guess was wrong. A bike-share rebalancing agent on Claude Fable 5.2 began getting a 400 from the Claude API, and its developer blamed preserved thinking, the check that binds each `thinking` block to the conversation before it. Nothing in the history had been edited. The new code had inserted a `role: "system"` message about a closed dock directly after the model's plain text answer.

This 400 is a placement error and not a binding failure. A mid-conversation `role: "system"` message must follow either a user message or an assistant message that ends in a server-tool result. Anywhere else it is rejected.

The developer moves the dock notice so that it comes after the next user message, which can be the one carrying `tool_result` blocks. The rule also covers turn-scoped messages that set `clear_at` under beta `mid-conversation-system-clear-at-2026-08-21`.